**Finding the organizations under a parent organization**

To see which organizations exist under a parent organization, send a GET request to `https://api.anthropic.com/v1/compliance/organizations`. The Claude API reference calls this operation List organizations, and it belongs to the Compliance API. The scope of the result is the parent organization: what comes back in the `data` array is the set of organizations beneath it, delivered in pages of up to 1000 entries.